Reviewing a draft investigation, a skeptical metrology lead circles two statements: that a reading was several times over its limit, and that no maintenance happened that week. She wants to see how each was established.

The `root-cause-capa` skill in Anthropic's Claude for Manufacturing plugin requires a figures block for this, as part of the evidence appendix and per `shared/computed-figures.md`. It lists every limit, mean, ratio, count and cluster share stated anywhere in the output, each with the computation it came from. Her ratio appears there with its calculation, and the prose quotes the block.

Claims of absence are backed too. A statement such as no prior NCR (nonconformance report) or no maintenance event in the window carries the query that returned nothing. The block stays on the internal side of the redaction diff, which separates the internal report from the customer version.